**Uploaded some documents through the Files API before remembering that we're on Legacy ZDR. It worked. What does that mean for the data?**

Those files sit outside your Legacy zero data retention (ZDR) arrangement and follow the Files API's own policy: they are retained until explicitly deleted or until their configured expiration. The upload succeeded because, under Legacy ZDR, the Claude API doesn't block a ZDR-ineligible feature unless that feature's eligibility entry says otherwise.

Such features are stateful by nature. The Files API stores files, the Batch API stores jobs, and code execution runs in persistent containers. Using one steps outside Legacy ZDR for that specific data, which is retained under the feature's documented policy. To discuss deletion options for non-ZDR features, contact your Anthropic account representative.